Monitoring an application, investigating a production issue and querying telemetry data can all be done without leaving the editor when Claude Code is linked to Firetiger's MCP-powered platform. The piece that makes that link is the Firetiger plugin, which appears in the Claude plugin marketplace with the description "Claude Code plugin for Firetiger observability workflows and MCP-powered investigations."